Qonto is a medium-sized financial services company in the EMEA region (Europe, the Middle East and Africa). According to Anthropic's customer case study on the company, more than 600,000 businesses across eight European markets run their banking and bookkeeping on Qonto. Its customers run their own businesses: they are solopreneurs, freelancers, newly created companies and small teams. Few of them have a finance team behind them.